Priya is a front-end developer at an online language school. Tutors say their faces look soft on the school's web lessons, and she wants one reference that explains how to get sharper video out of Zoom in the browser.

The partner-built Zoom plugin, at `partner-built/zoom-plugin` in Anthropic's knowledge-work-plugins GitHub repository, has a use-case guide for this called HD Video Resolution. The plugin is a Claude plugin for planning, building and debugging Zoom integrations. The guide covers achieving 720p and 1080p video in Zoom Web SDKs, including the viewport size requirements that affect resolution.

It names two skills as needed: **zoom-meeting-sdk** (Web) and **zoom-video-sdk** (Web). Priya will find the file at `skills/general/use-cases/hd-video-resolution.md` inside the plugin directory, with configuration examples for both SDKs.